The developer of a neighborhood events newsletter has configured an agent that knows its job well. He wants it to run weekly and drafts the setup with only the agent, the environment and a time, figuring the agent will know what to do when it wakes up.

A scheduled deployment in Claude Managed Agents needs more than that. It creates a session on each cron firing, and its `initial_events` field holds the events that kick off each run. That list must contain at least one starting event, either a `user.message` or a `user.define_outcome`. A message start looks like this in Python:

```python
initial_events=[
    {
        "type": "user.message",
        "content": [{"type": "text", "text": "Look for new local events."}],
    },
]
```

If the run's job is one deliverable, such as the finished newsletter, `user.define_outcome` with a rubric is the default choice. Deployments require the `managed-agents-2026-04-01` beta header.